Text that overflows its box in a preview may fit in the delivered deck, and text that seems to fit may overflow. The cause is font substitution: the preview is rendered by LibreOffice, which replaces fonts it lacks, sometimes with ones of different widths, while the font names stored in the .pptx are drawn by the user's own PowerPoint. This warning about visual QA, the step of inspecting rendered slides, is given to Claude in the typography guidance of Anthropic's pptx skill in the anthropics/skills repository.